**`unauthorized_client` leaves the code usable**

`unauthorized_client` from the code exchange in Claude Platform OAuth linked billing (beta) is a refusal that doesn't consume the authorization code. That code lasts 5 minutes, so correct your app's setup in the Claude Console and exchange the very same code again. A second refusal may only mean that the saved change hasn't reached `auth.claude.com`, which can take a few minutes. Wait, then retry. Should the code expire before an exchange succeeds, the customer has to be sent to approve again.